Three things have to be stated when image bytes travel inside a Claude API request: that the image is base64-encoded, what format it is in, and the encoded content itself. For a PNG the format is written `"image/png"`. Each item has its own field in the image block's `source` object, namely `type`, `media_type` and `data`, in that order in this TypeScript fragment.

```typescript
source: {
  type: "base64",          // how the image is supplied
  media_type: "image/png", // the image format
  data: imageData,         // the base64 string
}
```